**An error on the approval page that your app never hears about**

A person may report seeing an error while approving, though your redirect URI received nothing. In Claude Platform OAuth linked billing (beta), this occurs when the `request_uri` was created more than 10 minutes earlier or had already been used once. From your side it looks the same as someone closing the approval page, which also produces no callback. Since the cases are indistinguishable, respond to each identically: send the person to approve again, starting from a new pushed authorization request.